"Waiting for your reply" is the message an insurance-quote comparison tool shows whenever a helper agent goes quiet. Agents at the brokerage complained that sometimes they replied and nothing moved, because the helper had actually stopped over spending.

In Claude Managed Agents (beta) multiagent sessions, a quiet helper produces `session.thread_status_idle` on the session stream, with `session_thread_id`, `agent_name` and `stop_reason`. A thread is the separate event stream in which one agent runs. The event covers two different situations: the thread is awaiting input, or it is paused because the session's shared budget was reached, in which case it carries `stop_reason: budget_reached`.

The event name alone can't separate them, so the tool must read `stop_reason` before choosing a message. That field has the same shape as `session.status_idle.stop_reason`, which lets the developer reuse whatever handling already exists for the session-level idle event.